**Fields saved by `drop_block_probe.py --json`**

`drop_block_probe.py --json` writes the results of replaying captured conversations against the first-party Claude API to test preserved thinking on a model such as Claude Mythos 5.2. The output consists of request ids, statuses, entries, headers, digests, token counts and file names. Message content is absent. One precaution remains before it leaves your machine: search the output for part of your API key or token.